**Q: I'd rather not paste long-lived secrets into my MCP tunnel deployment. What's the suggested way to authenticate it?**

Use programmatic access, the recommended method for MCP tunnels on Claude Platform (research preview on the Claude API). The tunnel stack, meaning the components running in your network, has to authenticate to the Tunnels API. With programmatic access, you configure Workload Identity Federation at the time you create the tunnel. From then on the stack handles credentials automatically: it mints short-lived API tokens from your identity provider, retrieves the tunnel token, and both generates a CA (certificate authority) certificate and registers it. The other choice is manual authentication, in which you provide static credentials yourself.